**Does `upstream.allowed_ips` merge with the built-in private ranges? I'd like to list only the extra subnet for our Claude Platform MCP tunnel.**

There is no merge. Once you set `allowed_ips` on the MCP tunnel proxy (research preview), your list takes the place of the RFC1918 default (`10.0.0.0/8`, `172.16.0.0/12`, `192.168.0.0/16`). Listing only the extra subnet would leave out the private addresses of your other upstream MCP servers.

Include the private ranges those servers use along with the new entry. Suppose they run in `10.0.0.0/8` and `192.168.0.0/16`:

```yaml
upstream:
  allowed_ips:
    - 10.0.0.0/8
    - 192.168.0.0/16
    - 198.51.100.0/24   # example: your extra subnet
```

For the extra entry, pick the narrowest CIDR that covers the legitimate address.